# How to build a block-based system message in Java, Go and C#

A system message is a message with the role `system` in a Claude Messages API request. In the SDK versions for API version `2026-10-21`, its content types differ from those of user and assistant messages, and beta adds `tool_addition` and `tool_removal` blocks alongside text.

**Step 1: Choose the block type.**

| SDK | Non-beta | Beta |
| --- | --- | --- |
| Java v3 | `TextBlockParam` | `BetaSystemMessageParam.Content.SystemMessageContentBlock` |
| Go v2 | `TextBlockParam` | `BetaSystemMessageParamContentUnion` |
| C# v13 | `TextBlockParam` | `SystemMessageContentBlock` |

**Step 2: Build the content.**

In Java, one method replaces both `addSystemMessageOfBlockParams` and `addSystemMessageOfBetaContentBlockParams`. Non-beta text blocks go in without `ContentBlockParam.ofText(...)` around them:

```java
builder.addSystemMessageOfBlocks(List.of(textBlock));
```

Java's beta blocks come from `ofText`, `ofToolAddition` or `ofToolRemoval`. `addSystemMessage` now accepts the system content class, `SystemMessageParam.Content`.

In Go, `SystemMessageParam.Content` is a `[]TextBlockParam`. For `NewBetaSystemMessage`, swap `anthropic.NewBetaTextBlock("Be brief.")` for this value:

```go
anthropic.BetaSystemMessageParamContentUnion{OfText: &anthropic.BetaTextBlockParam{Text: "Be brief."}}
```

In C#, `SystemMessageParamContent` and `BetaSystemMessageParamContent` each hold a string or a list of the block type in the table. Reusing a `List<ContentBlockParam>` or `List<BetaContentBlockParam>` fails, as those lists no longer convert. The general content classes were renamed too, from `MessageParamContent` to `MessageContentParam` and from `BetaMessageParamContent` to `BetaMessageContentParam`.

**Step 3: Set the beta-only fields.** In Go v2 and C# v13, `ClearAt` and `OutputConfig` belong to `BetaSystemMessageParam`. Go code that mentions the `BetaMessageParamClearAt` type or its constants must switch to names starting with `BetaSystemMessageParamClearAt`.

**Step 4: Guard later reads.** In C#, `Content` is optional on `BetaSystemMessageParam`, so check `BetaMessageParam.Content` for `null`.